An intern on a parking-payments team tries to be thorough and passes every file by name to `ant apply`, including `README.md` and `ci/pipeline.yaml`. The senior developer always runs `ant apply .` and has never had trouble with those files.

The difference is walking versus naming. While walking a directory, `ant apply` looks for a top-level `type` field, a known parent directory such as `agents/`, or a file name starting with the resource kind. Files matching none of these, like READMEs and CI configuration, are skipped.

Naming such a file on the command line removes that skip. An unmatched Markdown file is treated as an agent, so `README.md` would be applied as one. An unmatched YAML or JSON file is an error, which is what `ci/pipeline.yaml` causes. Passing the project directory avoids both outcomes.